**`SELF_HOSTED_RUNNER_SIGKILL_GRACE_MS`**

`SELF_HOSTED_RUNNER_SIGKILL_GRACE_MS` sets how long the Claude Code self-hosted runner waits for the OS to deliver `SIGKILL` to a child process stuck in uninterruptible I/O before the runner exits itself. The default is `30000` milliseconds, but the value is floored at `--post-session-hook-timeout-sec` plus 15 seconds, with 30 more when `--push-outcome-on-release` is set. At defaults, the effective minimum is 75 seconds. The setting is environment-only, and self-hosted environments are in public beta on Team and Enterprise plans.